Attaching a customer-managed key to a workspace, or enabling the Enterprise Frontier Safeguards beta there, starts a record of Anthropic personnel access to covered data for that single workspace. These are the two actions that do so on Claude Platform on AWS. A further action counts on Claude Platform and on Claude Models on Google Cloud (Anthropic managed): switching off Anthropic Human Review for the workspace. In each case, the feature being activated is Access Transparency.